**How much lead time should I budget for adding a customer-managed key to a busy workspace?**

*I'd penciled in a five-minute change, with a revert if something breaks.*

Both parts of that plan need adjusting. For an Enterprise Frontier Safeguards (EFS) workspace on Claude Platform that already serves traffic, a customer-managed key (one you create in your own key management service) can take up to a day to take effect after you save it under **Encryption key** in the Claude Console. Schedule around a full day.

A revert isn't available, since attaching a key is permanent. The key also turns off some features, so check what changes with a key and read its limitations beforehand. EFS itself is in beta.